**Q: I've got IDs beginning with `ocon_` from our Claude OAuth integration. What do they point to?**

An ID that starts with `ocon_` identifies a connection, which in Claude Platform OAuth (beta) is the record of a link to your app. What it links depends on the kind. A customer's connection ties that customer's Claude organization, their organization account with Anthropic, to one of your user profiles, the records in your own organization that stand for customers. A sign-in connection ties a person's Claude account to your app. The revocation endpoint at `https://auth.claude.com/v1/oauth/revoke` accepts a connection's ID in the `connection_id` parameter.